Tomás writes product descriptions for an online furniture shop and uses Claude to draft them. His prompts are long and rambling, and the drafts come back vague. He wants to learn how to write better instructions.

For that, Claude Academy has the "Prompt engineering techniques" section of its course "Claude with Google Cloud's Vertex AI". The section opens with a lesson called Prompt engineering and then teaches four techniques, one per lesson: Being clear and direct, Being specific, Structure with XML tags, and Providing examples. It is the third section of the course, following Prompt evaluation. Tomás can finish with the quiz on prompt engineering techniques, which closes the section.